**After the Go SDK upgrade our service started authenticating with the profile named in code instead of the key in its environment. Bug?**

That's intended. In v1 of the Anthropic Go SDK, `ANTHROPIC_API_KEY` and `ANTHROPIC_AUTH_TOKEN` took priority over `option.WithConfig`, `option.WithProfile` and `option.WithFederationTokenProvider`. In v2, which uses API version `2026-10-21`, a single credential option given to `anthropic.NewClient` is used as it is, and no credential is read from the environment or from a profile on disk.

```go
// v2: uses the "work" profile even when ANTHROPIC_API_KEY is set
client := anthropic.NewClient(option.WithProfile("work"))
```

To keep using the environment's key, pass no credential option. The client then checks `ANTHROPIC_API_KEY` first.